**Tool search tool: result count**

Each search made with Claude Platform's tool search tool yields up to 5 matching tools unless told otherwise. The matches arrive as `tool_reference` blocks, which the API expands into full tool definitions. Five is a default and not a fixed ceiling: a Claude 4.5 or later model can override it by including a `limit` in the input of its search.